The README of the Anthropic Computer Use Demo recommends against sending screenshots at resolutions above XGA/WXGA, two display resolution standards, of which XGA is 1024x768. The stated reason is to avoid issues related to image resizing. According to the README, relying on the image resizing behavior in the API "will result in lower model accuracy and slower performance" than implementing scaling directly in your tools.